**Q: In MCP sampling, is there a way to force the model to call a tool, or to forbid it? And what happens if I set nothing?**

Both are possible through `ToolChoice`, the Model Context Protocol (MCP) interface that controls tool selection behavior for sampling requests:

```ts
interface ToolChoice {
  mode?: "none" | "required" | "auto";
}
```

To force a call, use `"required"`: the model MUST use at least one tool before completing. To forbid calls, use `"none"`: the model MUST NOT use any tools. The third value, `"auto"`, lets the model decide whether to use tools. Because `mode` is optional and `"auto"` is the default, leaving it out leaves the decision to the model. `ToolChoice` is deprecated as of protocol version 2026-07-28 (SEP-2577) and remains in the specification for at least twelve months.